A small outdoor-gear retailer has two engineers, and neither wants to run a conversation loop or store chat sessions for a shopping assistant. They ask which parts someone else could operate and which would stay with them.

Anthropic's commerce-agents GitHub repository answers this in its `shopping-agent/managed-agents` directory, which deploys the shopping agent as an Anthropic-hosted agent on the Managed Agents API (beta). The work is split three ways. The platform runs the agent loop and holds the session. The skills, prompt and tool contracts come from the repository. The retailer's commerce data stays behind an MCP server, a tool server that the retailer hosts itself. The agent sees what that server returns on each call and nothing else, so the two engineers build the server and their app while the platform handles the loop.